**If I leave `anthropic-beta: files-api-2025-04-14` in our Claude client forever-ish, what behavior am I locked into?**

You keep the beta shapes. The Files API is out of beta and needs no beta header, but migrating is optional, and requests carrying this header continue to work. With it, list responses look like `{ data, has_more, first_id, last_id }`, and you page using the `before_id` and `after_id` cursors. File objects come back without `expires_at`, the timestamp showing when a file expires. Uploads must set `Content-Type` on the uploaded file part. Your integration behaves this way until you remove the header, which switches requests to the current shapes.